In a warehouse inventory agent, a supervisor can press a button that tells Claude to stop reordering stock. The button fires at any time, and the code inserts the instruction into the history immediately. Some presses produce a 400 error from the Claude Messages API, usually while a stock lookup is still running.

The instruction travels as a mid-conversation system message, a `role: "system"` entry in `messages`. If such a message carries content, two rules explain these failures. It can't sit between a `tool_use` block, where Claude calls a tool, and the `tool_result` that answers the call. It must also either come before an `assistant` turn or be the last entry of the array, so a `user` message directly after it is rejected.

The agent should queue the supervisor's instruction, add the `user` turn with the `tool_result` blocks, append the system message last, and send the request.